**Java exception names and the Claude API statuses they stand for**

`BadRequestException` represents a 400 in the Claude API Java SDK, and its siblings in `com.anthropic.errors` follow one per status:

* `UnauthorizedException`: 401
* `PermissionDeniedException`: 403
* `NotFoundException`: 404
* `ConflictException`: 409
* `ContentTooLargeException`: 413
* `UnprocessableEntityException`: 422
* `RateLimitException`: 429
* `GatewayTimeoutException`: 504
* `OverloadedException`: 529

`InternalServerException` spans every 5xx, including 500, 504 and 529. Classes for individual error codes, which name one specific cause of an error, can sit elsewhere, as `com.anthropic.models.EnforcedSpendLimitReachedException` does.